What You'll Do is the responsibilities part of a job post in the Job Post Structure Guide, which comes with the job-post-builder skill in Anthropic's Small Business plugin. The guide specifies a bulleted list of 4–7 items written with action verbs. Each bullet starts with what the person will own, not what they will help with. Exhaustive laundry lists are to be avoided in favor of the few things that matter most.